One count line and at most 10 error lines can stand in for a whole server log. Claude gets that result by writing Python that fetches the log through your custom tool and discards the lines it does not need before printing anything:

```python
log_text = await fetch_logs({"server_id": "srv-01"})
errors = [line for line in log_text.splitlines() if "ERROR" in line]
print(f"Found {len(errors)} errors")
for error in errors[-10:]:
    print(error)
```

The full log is handled in the code execution container, which reduces token use. This is the data filtering pattern of programmatic tool calling, a Claude API feature that depends on the code execution tool at `code_execution_20260120` or newer.